**Glossary: the terms behind ZDR coverage for Claude Code**

Several similar names appear when people discuss retention for Claude Code. These entries keep them apart.

**Zero data retention (ZDR).** An arrangement under which customer prompts and responses are not stored at rest once the API response is returned, except where needed to comply with law or combat misuse. Claude Code is eligible for it by two separate offerings, defined next.

**Legacy ZDR arrangement for the Claude API.** The first offering. It reaches Claude Code when two things are true together: Claude Code is running on pay-as-you-go API keys from a Commercial organization, and that same organization holds the arrangement. Contract terms or the Anthropic account representative can confirm whether it does.

**ZDR for Claude Code on Claude Enterprise.** The second offering, which concerns Claude Code used through Claude Enterprise and not through pay-as-you-go keys. Anthropic enables it for an organization.

**Organization.** The unit at which ZDR is enabled. A second organization opened under the same account does not pick up ZDR automatically; the Anthropic account team enables it separately. For a developer on API keys, the organization that issued the key is therefore the one to check.

**Claude Code ZDR documentation.** The material at code.claude.com/docs/en/zero-data-retention. Its subject is the Claude Enterprise offering, including which features are disabled and how to ask for enablement. Its scope stops at Claude Enterprise organizations, so a Commercial organization on pay-as-you-go keys will not find its Legacy ZDR arrangement described there.